**Got a 503 while listing eligibility list versions. Where do I look to see which error it was?**

Read `error.details.error_code` in the response body. The Claude API's beta List Eligibility Lists endpoint (`GET /v1/user_profiles/eligibility_lists`) has one error code of its own, `authorization_check_unavailable`, which comes with HTTP status 503.

Your handler shouldn't assume that this is the only failure it will see. Any method in the Claude API can also return the general HTTP errors, so cover those as well, and match on the `error.details.error_code` value when you want to detect `authorization_check_unavailable` specifically. The endpoint can be called only by platforms that Anthropic has approved for it.